Federation profiles are the `ant` CLI's better fit for CI jobs that issue multiple commands against Anthropic's Admin API under workload identity federation. Such a profile stores the access token from one command to the next. The alternative, the federation environment variables such as `ANTHROPIC_FEDERATION_RULE_ID` and `ANTHROPIC_IDENTITY_TOKEN_FILE`, calls for a fresh JWT before every new process when the JWT has a `jti` claim, since those are accepted once by default. GitHub Actions tokens fall in that group.